# Planning sheet: a large change across several `Workflow` calls

A developer asks for a logging layer to be replaced throughout a large codebase. The application is Anthropic's orchestration mode example for the Claude API (Python SDK, model `claude-opus-5-6`), and the mode is on, so the model has standing consent to call `Workflow`, the custom tool that runs subtask prompts as parallel agents. The mode relies on mid-conversation system messages, available on supported models and platforms. This plan follows the guidance in the tool's description.

**Step 1: find the work.** The suggested hybrid default is to scout inline before fanning out, so the subtasks come from a discovered work-list.

**Step 2: size the subtasks.** Each one covers a distinct concern, component or question. "How the storage component logs errors" fits that rule, while "lines 1 to 50 of one file" does not, because per-line and per-section splits are discouraged. The count follows the request. About ten subtasks is rarely exceeded for a focused review of a module of a few hundred lines, but broad work on a large codebase, such as an audit, can justify more.

**Step 3: sequence the phases.** Multiphase sequencing makes understand, design, implement and review separate workflow calls, with results read between them.

**Step 4: check the results.** Adversarial verification sends a second wave of agents to test the first wave's findings against the code they came from. A completeness critic is one agent assigned to look for what the rest overlooked.

**What comes back.** A subagent finishes by calling `report_findings` exactly once, which ends its task. An illustrative input:

```json
{
  "summary": "The storage component still uses the old logger. Two call sites remain.",
  "findings": [
    {"claim": "An old logger import remains.", "evidence": "storage.py, line 4", "severity": "medium"}
  ]
}
```

Every added wave multiplies token usage.